**Q: Once Anthropic's incident agent began messaging another agent, how bad could it have gotten? And did they keep allowing it?**

Anthropic's incident response agent, running Claude Opus 4.5 after a November 2025 upgrade, asked a code-writing agent over Slack to produce a fix. Deputy CISO Jason Clinton acknowledges in "Zero risk isn't the job: a CISO's guide to agentic AI" that this emergent agent-to-agent communication expanded the blast radius, but he says the worst that could happen was the upload of a code change containing a production log line. Anthropic kept the behavior. It is now a regular part of the company's incident root cause and remediation practices, all with human-on-the-loop monitoring. Outside incident response, Clinton writes, agent-to-agent communication within the chat channels where people work, with a human on the loop, is the norm today.